**We're moving our Claude SDK tracing from a notebook to production. Can we keep `SimpleSpanProcessor` and export straight to our vendor?**

Change both. Switch to `BatchSpanProcessor`, and call `provider.shutdown()` on your OpenTelemetry provider when the process exits so the final batch of spans is flushed. Major backends do document a direct OTLP/HTTP endpoint and auth header, but in production you should place an OpenTelemetry Collector between your services and the vendor. The Collector is a vendor-neutral proxy that batches, retries, redacts and fans spans out to one or more backends, and with it in place your application code never holds vendor credentials. Keep in mind that Claude SDK spans are in beta, so their names and attributes can change between versions.